# Two routes to Claude on Google Cloud, compared for Go developers

Google Cloud offers Claude models in two forms, and the Anthropic Go SDK gives each form its own package. The names are close enough to confuse, so the manager of the offering is the detail to check first.

| | Claude Models on Google Cloud (Google managed) | Claude Models on Google Cloud (Anthropic managed) |
|---|---|---|
| Import path | `github.com/anthropics/anthropic-sdk-go/v2/vertex` | `github.com/anthropics/anthropic-sdk-go/v2/googlecloud` |
| Entry point | `vertex.WithGoogleAuth(ctx, region, projectID)` or `vertex.WithCredentials(ctx, region, projectID, creds)` | `googlecloud.NewClient(ctx, cfg)` |
| Inputs | Context, region and project ID, plus `creds` in the second function | Context and a `googlecloud.ClientConfig` value |
| Workspace ID | Not among the arguments | `WorkspaceID` on the config, or `ANTHROPIC_GOOGLE_CLOUD_WORKSPACE_ID` |

The `googlecloud` client is in beta.

Both `vertex` functions take a region and a project ID. They differ in the last argument: `vertex.WithCredentials` also accepts `creds`, while `vertex.WithGoogleAuth` stops at the project ID.

A developer who has already used Claude Platform on AWS from Go will recognize the shape of the Anthropic-managed Google Cloud client. The AWS constructor, `anthropicaws.NewClient(ctx, cfg)`, likewise takes a context and a config struct, in its case `anthropicaws.ClientConfig`. Its workspace ID also has two possible homes: the `WorkspaceID` field or the `ANTHROPIC_AWS_WORKSPACE_ID` environment variable. That support is available in beta as well. The two variables have different names, so a deployment that moves from Claude Platform on AWS to the Anthropic-managed Google Cloud offering and relies on the environment needs `ANTHROPIC_GOOGLE_CLOUD_WORKSPACE_ID` set.